A veterinary clinic's client-handout writer runs as an agent that researches pet nutrition. Two things bother the developer: pet-food shopping sites keep turning up among its sources, and one enormous fetched page crowds out everything else.

Claude Managed Agents (beta) handles both through the toolset's `configs` entry, which holds the settings for the `web_search` and `web_fetch` tools. Listing the shopping sites in `blocked_domains` keeps the agent away from them, while `allowed_domains` works from the other direction and names the sites that the tools may reach. `max_content_tokens` caps how much fetched content comes back. The same entry offers `enabled` to switch a tool on or off and `user_location` to localize search results.

Networking adds a second restriction. If the agent's environment uses `limited` networking, that environment's `allowed_hosts` applies to `web_search` and `web_fetch` too, so check it when an allowed site stays unreachable.